**One request, start to finish: what the Claude Messages API counts and when**

Follow a single Messages API call in which a user asks a 50-token question about a 200k-token document that is already in the prompt cache.

*At the start.* The call counts toward requests per minute (RPM). The API also estimates how much of the input tokens per minute (ITPM) limit the call will use. That first figure is provisional.

*While it runs.* The ITPM estimate is adjusted to match the number of input tokens actually used. Under the default ITPM limits, two fields count: `input_tokens` and `cache_creation_input_tokens`. The document arrives as `cache_read_input_tokens`, which ITPM ignores. On an earlier call that wrote the document to the cache, those same tokens did use ITPM capacity.

*As output appears.* Output tokens per minute (OTPM) applies in real time and counts only tokens that the model generates. A generous `max_tokens` value carries no rate limit penalty.

*In the reported token counts.* The call shows `input_tokens: 50`, because that field covers only what comes after the last cache breakpoint. The full input is the sum of three fields:

```text
total_input_tokens = cache_read_input_tokens + cache_creation_input_tokens + input_tokens
```

Here the sum is 200,050 tokens, of which 50 count toward ITPM.

*If a limit is passed.* RPM, ITPM and OTPM are measured for each model class, and exceeding any one of them produces a 429 error that describes which limit was exceeded. A sharp increase in usage can cause a 429 as well, through ramp limits, which cap how fast token usage on a model can grow. When the response carries a `retry-after` header, the client waits that many seconds before it tries again.